**When the schema gives no single type for an MCP Inspector CLI argument**

Some tool arguments have no single declared type: the key may be missing from the tool's input schema, or it may have a union type. In those cases valid JSON is parsed and anything else travels as plain text. An empty value is handled separately: a string or undeclared property receives `""`, while a typed non-string property rejects it as a usage error. The MCP Inspector CLI applies this behavior to `--tool-arg`, its `key=value` flag for `--method tools/call`, where the empty form is written `key=`.

```bash
--tool-arg extra=1     # undeclared key, parses as JSON: 1
--tool-arg extra=abc   # undeclared key, doesn't parse: "abc"
```